Bundles and connectors set up for Claude Tag, together with the credentials set up for it, are stored on Anthropic's side and belong to the organization. They don't belong to any Slack workspace. A workspace or channel scope in Claude Tag records which bundles and access are applied there, but the organization remains the owner of the bundles themselves.